The whole plan of a structural biologist rests on two proteins binding each other, and she asks a colleague whether better equipment next year might rescue the project if they don't. The Risk Assessment and Assumption Analysis skill in Anthropic's Bio-Research plugin classifies her premise as a Type A assumption, an assumption about biological reality. The skill defines these as facts about the world that either are or aren't true, and says they won't change during the project. So if the proteins do not physically interact, improved methods will not alter that. Other Type A examples in the skill are that new cell types exist beyond what's currently known, that a particular gene regulates the process being studied, that a pathway functions in the organism of interest, and that the biological effect size is detectable.